A furniture restoration studio's sourcing agent has four kinds of tools: a custom inventory lookup, a supplier catalog reached through an MCP connector, a browser for auction sites, and desktop control for a label-printing program. The developer hopes to have Claude loop over all four in one script.

On the Claude API, scripted tool use is programmatic tool calling, which runs in a code execution container with `code_execution_20260120` or later. Of the four, only the custom inventory tool is a candidate. Tools provided by an MCP connector cannot be called programmatically. Neither can the computer use toolset (`computer_toolset_20260801`) or the browser use toolset (`browser_toolset_20260801`). For those two toolsets, `allowed_callers`, the field that says who may call a tool, accepts `"direct"` and no other value. The loop therefore covers inventory lookups, and the catalog, browser and desktop steps stay outside the script.